**Running Claude Code non-interactively, an MCP tool timed out and the message mentions a question nobody answered. What question?**

The MCP server asked for input during the tool call through elicitation, the way a server puts a question to the user. The call's time limit ran out before an answer came. In non-interactive mode, the result reads:

```text
MCP server "<name>" tool "<tool>" timed out after <N>s. The server asked the user a question, and no answer came before the time limit. Do not call this tool again in this turn. Tell the user that the server's question got no answer, and wait for their reply.
```

Before v2.1.310, the result ended at `timed out after <N>s` and said nothing about the question.